**What lifts a `budget_reached` stop in Claude Managed Agents**

`budget_reached`, seen as the `stop_reason` of a `session.status_idle` event, leaves a Claude Managed Agents session idle without ending it. Exactly two actions resume it: changing the session's budget, or removing the budget. Nothing else restarts the work. When choosing a new budget amount, note that it is expressed in cents, so "500" is $5.